Why does every Claude Managed Agents flow begin with something other than the session? A session needs an agent ID to refer to, and that ID exists only once the agent has been created. The order is therefore fixed: `client.beta.agents.create()` (`POST /v1/agents`) comes first and `client.beta.sessions.create()` second, as written in the TypeScript SDK. Because agents are reusable and carry versions, the first step does not have to be repeated for each new session.